**When a Slack channel can't be found in a Claude Tag audit**

An audit script searches for a channel and finds no match. If the organization is on a Slack Enterprise Grid, the next attempt uses the Grid's ID. If that also finds nothing, the script reads the workspace with inherited values instead. A channel that isn't set up stores no settings and follows its workspace. The step being retried is the lookup by Slack ID, which supplies a channel's `slch_` ID in the beta, Claude Enterprise-only Claude Tag API.